`created_at` in an `external_key` or `external_storage` event from Claude Platform organization webhooks (beta) records the moment Anthropic first tried to send the event. For `external_key` events, which cover customer-managed encryption keys, it isn't the time the key failed or recovered. For `external_storage` events, which cover customer-owned storage buckets, it isn't the time the check ran. The value can include fractional seconds:

```json
"created_at": "2026-11-20T09:14:07.482913Z"
```